**Pairing a reading question with the evidence a strong answer uses**

Every text-dependent question or writing task in an English language arts lesson has a prompt for students, and it may also carry a note telling the teacher what a strong answer would cite. The prompt goes in a `student` field and the note in an optional `teacher` field:

```
{student: <prompt>, teacher?: <what a strong answer cites>}
```

Anthropic's `k12-lesson-plan-creation` skill has Claude register these entries in `lesson.json` one per key, numbered from `shared.q1` up to `shared.qN`.